Haven't settled on an AWS route to Claude yet? Claude Opus 5.5, Opus 5, Fable 5.1, Fable 5, Sonnet 5.5, and Haiku 5.5 support SDK-level retries of refused Messages API requests whichever one you pick. Beyond that shared group the totals diverge: Amazon Bedrock (bedrock-runtime) leads with eleven models, Claude Platform on AWS has nine, and Amazon Bedrock has eight. These counts describe client-side fallback, a beta SDK middleware.